The `status` of a spend limit increase request in the Claude Enterprise Spend Limits API takes one of three values: `pending`, `approved` or `denied`. A `pending` request awaits admin action, while `approved` and `denied` are both terminal. Each member can have at most one `pending` request at a time. Only a `pending` request blocks a new one, so a member whose request was denied can send another right away.